MAX_GAINS, MAX_LOSSES and FIFO_IMPAIRMENT are TRES Finance cost basis strategies described in the tres-cost-basis skill of the TRES Finance plugin for Claude Code. MAX_GAINS disposes of the lowest-cost lots first, which maximizes realized gains. MAX_LOSSES disposes of the highest-cost lots first, which maximizes realized losses and is useful for tax-loss harvesting. FIFO_IMPAIRMENT is first-in, first-out with impairment accounting support, meant for organizations that use impairment write-downs.